**`/context`, `/compact` and `/ultrareview` messages in Claude Code 2.1.216**

`/context`, `/compact` and `/ultrareview` are Claude Code slash commands whose messages changed in version 2.1.216. `/context` started showing an explicit warning when the conversation exceeds the context window. A failed `/compact` started displaying as an error. The diff-too-large error from `/ultrareview` was improved to show three things: the configured limits, the measured diff size, and the largest contributing files.